**Is "refusals and fallback" on Claude Platform a way to make the same model reconsider when it says no?**

It's about a different model. A refusal is a request that the Claude model you asked for declines, and fallback is getting the answer from another model in its place. You can do that with server-side fallback, with client-side fallback, or with a retry in your own code.

Entries in a `fallbacks` list must be permitted fallback models of the requested model. For Claude Sonnet 5.5, that is `claude-sonnet-5`, and for Claude Opus 5, it is `claude-opus-4-8`. Claude Haiku 5.5 has none: it has no server-side fallback and no fallback credit, and a `fallbacks` list on it returns a 400 error.